**"Policy drift" sounds abstract to me. What does it look like in practice, according to the policy-monitor skill in claude-for-legal?**

The policy-monitor skill, in the ai-governance-legal plugin of Anthropic's claude-for-legal repository, gives three situations. In the first, an AI impact assessment approves a new AI use case on the condition that a human oversees it. In the second, a vendor AI agreement permits data processing that the policy doesn't mention. In the third, a triage result marks a new category of deployment as conditional and attaches a disclosure requirement. What the three have in common is that practice has changed while, in the skill's words, "The policy sits there unchanged." Catching that distance between approved practice and the written AI policy is the skill's purpose.